Draft the X, escalate, get more facts, watch and wait, something else: these five default branches form the starting point for a next-steps decision tree from which the lawyer chooses. They are not fixed, and Claude is told to adapt them to the output it has just produced, following `## Outputs` in the plugin's CLAUDE.md file. Ending with this tree is an instruction of the gap-surfacer skill, which tracks compliance gaps in Anthropic's regulatory-legal plugin in the claude-for-legal GitHub repository.